**Getting every GitHub pull request reviewed automatically**

A team that wants each pull request in a GitHub repository reviewed without someone starting the review needs something other than the local command. In Claude Code, `/code-review` is run by a person at the prompt of their own session. The automatic option is a managed service, and switching it on is the job of an Owner or a Claude Ship admin. That service is called Code Review.